Nadia has just taken over platform tooling at a logistics firm, and her first job is to find out which parts of managing the company's add-ons for Claude can be scripted. She wants one place to start reading before she plans any automation.

That place is the beta organization Plugins API on the Claude platform, whose paths all begin with `/v1/organizations/plugins`. At the top level it offers five operations on Plugins themselves: create, get, update, list and delete. Below an individual Plugin sit three further groups of endpoints, for its versions, its installation settings and its shares:

```
/v1/organizations/plugins
/v1/organizations/plugins/{plugin_id}
/v1/organizations/plugins/{plugin_id}/versions
/v1/organizations/plugins/{plugin_id}/installation_settings
/v1/organizations/plugins/{plugin_id}/shares
```

Nadia can sort her work against those paths, noting in her plan that the API is in beta.